`bing-webmaster` is one of the components included in Bing Webmaster Tools by Markifact, a plugin in the Claude marketplace. Its description in the listing begins "Work in Bing Webmaster Tools through Markifact." The listing says to use it for Bing search performance by query, page or day, for crawl stats, for Bing keyword research, for URL and sitemap submission, and for blocking or unblocking URLs.